**`meetings.md` versus `../examples/` in the Zoom plugin**

`meetings.md`, the Zoom Meetings API reference in the rest-api skill of the partner-built Zoom plugin (anthropics/knowledge-work-plugins), is meant for endpoint discovery and inventory. It distinguishes its role from that of the skill's `../examples/` folder. The examples are there for orchestration patterns, and the reference says to use them that way, "not as the canonical source of path names."